**Q: We updated our self-hosted Agent Proxy and now some TLS connections fail. Is there a way back to how the earlier release negotiated them?**

Claude Code's self-hosted Agent Proxy has a setting that relates to TLS failures with a new or updated proxy: the `SELF_HOSTED_AGENT_PROXY_DISABLE_STRONG_TLS` environment variable. It defaults to `false`. When you set it to `true`, the proxy uses the TLS key exchange of earlier proxy releases. The change applies on both sides: with the hosts that the proxy connects to, and with the programs running in sessions.

```bash
export SELF_HOSTED_AGENT_PROXY_DISABLE_STRONG_TLS=true
```

Because the proxy reads environment variables when it starts, restart it after you change the value.